**Annotated script: finding API keys that never expire (Claude Admin API, Python SDK)**

This script is for a Claude Console organization. It prints the organization it is connected to, then lists active API keys that have no expiration.

```python
import anthropic

client = anthropic.Anthropic()

organization = client.organization.retrieve()
print(f"Auditing {organization.name} ({organization.id})")

for api_key in client.organization.api_keys.list(limit=10, status="active"):
    if api_key.expires_at is None:
        print(f"{api_key.id}: {api_key.name} {api_key.principal}")
```

**The first call.** `client.organization.retrieve()` hits `/v1/organizations/me`, which answers with the `id`, `type` and `name` of the organization that owns the credential. Printing it labels the report.

**The filter.** A key without an expiration has a `null` value in `expires_at`. Auditing that field is one of three recommended habits for keys; the other two are monitoring key usage and rotating keys periodically. The `limit` argument sets the page size, and the SDK fetches further pages automatically.

**The name column.** The output helps only if a reader can tell what each key is for, so give keys and workspaces meaningful names and descriptions.

**The principal column.** A principal of type `service_account_actor` points to a service account (`svac_...`), a non-human identity. Service account keys act as one, and so do Workload Identity Federation tokens. Federation adds two more resources: issuers (`fdis_...`), the registered OIDC identity providers whose tokens may assert workload identity, and rules (`fdrl_...`), which map issuer tokens to service accounts and scopes.

**Extending the script.** Looking up service accounts, issuers or rules requires an access token with the `org:admin` scope, because those endpoints accept no Admin API key. Set `ANTHROPIC_AUTH_TOKEN` and unset `ANTHROPIC_API_KEY`; when both are set, the SDK sends the API key.